**Someone told me that a Claude Managed Agents session is stuck with the tools its agent had at launch. I want to trial a different toolset in just one session. Do I have to start over?**

You don't. UpdateSession (`POST /v1/sessions/{session_id}`) accepts `agent.tools` and `agent.mcp_servers`, and either one acts as a session-local override, applying to that session only. The condition is timing: the session must be `idle` when you send the change.

That call also updates the session's `title` and `metadata`, so you can label the trial there. It won't take `vault_ids`, which is create-only and rejected on update. The SDK method is `client.beta.sessions.update` in Python and TypeScript and `client.Beta.Sessions.Update` in Go, each of which adds the beta header `anthropic-beta: managed-agents-2026-04-01`.